A mobile developer has a hook that runs her formatting script, configured in `~/.claude/settings.json` on her MacBook. When she works through Claude Desktop on a Linux dev box, the hook never fires and her other settings seem absent too.

She is using an SSH session, which runs Claude Code on the remote machine, and Claude Desktop doesn't copy the hooks and settings in her computer's `~/.claude/settings.json` to it. The fix has four parts:

1. Copy the hooks and settings into `~/.claude/settings.json` on the dev box.
2. Copy the hook scripts to the dev box as well.
3. Update the script paths in the hooks so that they match where the scripts now live on that machine.
4. Start a new session.